The Bing Webmaster Tools - Automations.app plugin, listed in the Claude marketplace, works with authorized data or exports. Its listing also sets two limits on what it does: the plugin does not track rankings, and it does not submit URLs. Within those limits, it analyzes Bing search performance, diagnoses index and crawl issues, and prioritizes fixes.